**Does key revocation reach Anthropic's safety screening metadata, or is that handled separately from CMEK?**

It's handled separately. With customer-managed encryption keys (CMEK), Anthropic encrypts stored data under a key that you control, but safety screening metadata isn't encrypted under that key. Anthropic retains it under Anthropic-managed encryption, so it remains readable after you revoke your key.

The category is limited. Safety screening metadata consists of records derived from Anthropic's automated safety scans, such as pattern identifiers and match indicators, and it isn't conversation content. If you're listing the effects of revoking a CMEK key, put this metadata among the records that revocation leaves readable.